**Session log: one afternoon with `/claude-api latency-optimize` on a recipe-tagging service**

A developer runs a service that tags recipes through the Claude API. It has no eval, meaning no test set that shows whether answer quality held after a change. She uses `/claude-api latency-optimize`, the subcommand for cutting time per completed task, three times.

**13:10, the subcommand with nothing after it.** No questions come first. It reads the code that calls the API and the timing logs, works out where the wait goes, and describes two or three changes that fit, each with its risk and what measuring it would take. No file is edited. The reply ends by stating that timing the changes spends real API money, giving the expected cost and asking for approval. Had the repository held no Claude API call, it would have said so and asked which code she meant.

**13:40, "just list the levers".** She gets a handful of options suited to her workload, one line each with what it risks. There are no edits, runs, questions or plan. A request for links would have returned documentation links for the fitting levers, led by Reduce Latency, minus any page that failed to load.

**14:15, "OK, make it faster".** These words ask for changes, so edits now appear in her working tree, uncommitted. One candidate would cost money. It is proposed with its price and stays out of the code until she chooses a cost limit that covers it.

The missing eval did not block the profile, the options or the diffs. It does limit the claims: no change is safe unchecked, none is called a win, and no seconds are quoted as a gain unless measured. `/claude-api build-eval`, which builds an eval, is offered once.